# Welcome memo for a developer joining a Rust project on the Claude API

You'll be working with the `anthropic` crate, the official Rust SDK, which is still in beta. Here is what we ask of new code, and why.

**Leave retries to the client.** When a request fails, the SDK retries it without help from us. Please don't wrap `client.messages().create(...)` in a loop of your own.

**Branch on types, never on wording.** A check that searches an error's message for a phrase won't pass review. Match the `CallError` variant, such as `CallError::Api` or `CallError::Timeout`. Inside `CallError::Api`, compare `error.kind()` with an `ApiErrorKind` value like `ApiErrorKind::RateLimit`.

**Know where the cloud clients live.** Reaching Claude through a cloud platform means enabling that platform's Cargo feature and using its dedicated client from `anthropic::platforms`. When you need to see how one is configured, open `src/platforms/<module>/mod.rs` in the crate's source, which Cargo places under `~/.cargo/registry/src/`.

**Pick the constructor that finds credentials.** Our deployments rely on the default AWS or Google credentials, and only some entry points discover them:

| Entry point on a platform client | Finds default AWS or Google credentials? |
|---|---|
| `Client::from_env()` | Yes |
| `ClientBuilder::from_env()` | Yes |
| `Client::builder()` | No, it looks for none |

Use `ClientBuilder::from_env()` when you still have something to set, such as `.region("us-east-1")` on the `bedrock_mantle` builder, before calling `build()`.